A chief information officer at a diagnostics company suspects that his teams disagree about how far along they are with AI. Some want to expand now, while others think the data systems are not ready. He wants an outside yardstick.

The AI Adoption Assessment, on Anthropic's Life sciences AI adoption index page at claude.com, is built for that question. It asks nine questions covering areas such as executive commitment, data infrastructure and regulatory readiness, and it returns an AI adoption score showing where the organization lines up. The score then determines the advice. Anthropic says the organization receives insights and next steps specific to its stage, whether it is building the foundation, running early pilots, or ready to scale.